Volunteers at a community book club meet through an Android app that one member wrote with the Zoom Video SDK. When someone joins late or turns a camera on, the grid of other people's squares stays as it was, and the member who maintains the app wants to fix it.

The Android troubleshooting guide in the partner-built Zoom plugin, from Anthropic's knowledge-work-plugins repository, calls this "Remote tiles not updating", where a tile is the on-screen square for another participant. Its first check is to validate the order in which event listeners are registered. Its second is to drive tile updates from participant and media events instead of static snapshots. In practice, the maintainer should review when the app attaches its listeners, and refresh the grid as participant and media events arrive rather than drawing it from one fixed reading of who is present.